An enterprise that wants to find out which AI clients are in use across its organization, secure them and manage them can find a product for that job in the Claude Marketplace, under agents and products. The product is Runlayer, which runs on Claude and is labeled an "AI Security and Enablement Platform." Its listing sums up the purpose in one line: "Discover, secure, and manage AI clients across your enterprise."